**Force Sync and Push Users after an Okta mapping change for Claude**

"Force Sync," found in Okta under Provisioning → To App, triggers a full re-evaluation of everyone assigned to the Claude app. It is needed after an attribute mapping change because an incremental sync doesn't update existing records. For specific people, use Provisioning → Push Users, select them, and choose Push Now. Then check the Okta System Log (Reports → System Log) for provisioning errors and confirm the updated emails appear in provisioning logs before anyone retries login. This applies to Claude Enterprise plans and Console organizations using SCIM provisioning.